**Getting an opening line and status notes from Claude Fable 5.2**

*Claude Fable 5.2 agent. UI shows nothing, then a tool fires. Long gaps after that. Fix?*

Request two things in the prompt: an opening line and regular updates. Claude Fable 5.2 might make its first tool call without saying what it's about to do, which explains the empty start. It also sometimes writes few progress updates during long runs of tool calls, which explains the gaps.

An instruction along these lines addresses both behaviors:

```text
Before your first tool call, tell the user in one line what you are about to do.
While you work, give regular progress updates.
```

For more on this behavior, read "Keep users informed during long turns" in the Claude Fable 5.2 prompting guide.